**I'm new to Zoom's OAuth stuff. The scope `zoom_events_tickets:write` says "Create event tickets", so can it only create them? And does it let me look tickets up too?**

It does more than create. The Zoom plugin's classic OAuth scopes reference, in anthropics/knowledge-work-plugins, lists three APIs for `zoom_events_tickets:write`: Create tickets, Update ticket and Delete a ticket. The admin variant, `zoom_events_tickets:write:admin` ("View and manage event tickets information"), lists those same three.

Lookups are a different matter. Get a ticket and List tickets are not listed under either write scope; they appear under `zoom_events_tickets:read` and `zoom_events_tickets:read:admin`. An app that both edits and reads Zoom Events tickets will therefore find its APIs split between the write and read entries.